**Looking Versus Changing: A Comparison of Spark Plugin Features**

The Spark plugin in the Claude marketplace can open any Spark email account to Claude, whether it is Gmail, Outlook, Exchange, iCloud, Yahoo or IMAP. Its features fall into those that retrieve information and those that alter something. The listing ties most of the second group to two permissions, write access and send access, each available only where the user has turned it on.

| Area | Retrieving information | Making changes | Permission for the changes |
|---|---|---|---|
| Email | Browse and search emails, list folders, read full threads with bodies and attachments | Draft and triage messages | Write access |
| Outgoing mail | Not applicable | Send drafts | Send access |
| Contacts | Look up contacts | Block or accept, set category, mark important or primary, toggle auto-summary | Write access |
| Calendar | Look up events, find mutual availability with teammates | Create, update, delete or RSVP to events; invite or remove attendees | Send access |

Two features sit outside the table. Claude can review meeting transcripts as part of reading and searching the workspace, and it can reclassify smart categories as part of organizing it.

Contacts and calendars differ in which permission they need. Blocking a contact is contact management, so write access governs it. Answering an invitation with an RSVP is calendar management, so send access governs it, the same permission that controls sending drafts. With only write access enabled, Claude could mark a colleague as important but could not invite that colleague to an event.